A platform engineer leaves Claude Code 2.1.186 running overnight jobs with nobody watching. She raised the retry count far above 15 so the jobs would ride out errors, and she asks why the higher number isn't honored.

Claude Code 2.1.186 changed `CLAUDE_CODE_MAX_RETRIES`, the environment variable for the maximum retry count, to cap at 15. For unattended sessions, that release's advice was to use `CLAUDE_CODE_RETRY_WATCHDOG` instead.

The version matters, because the two variables were later tied together. In Claude Code 2.1.199, `CLAUDE_CODE_RETRY_WATCHDOG` began raising the default retry count for non-capacity transient errors to 300 and lifting the cap of 15 on `CLAUDE_CODE_MAX_RETRIES`. On either version, the watchdog variable is the one for her overnight jobs.